**Plugin, MCP server, CLI**

A plugin is a package through which a Claude Enterprise organization extends Claude for its members, and it may hold components in any combination. Two component types deal with outside tools. An MCP server uses the Model Context Protocol to connect Claude to the tools and data of another system. A CLI is a command-line program that the plugin permits Claude to run. In a Plugins API response, an MCP server appears in the plugin's `components` list like this:

```json
{ "type": "mcp_server", "name": "crm", "description": null }
```